A contractor named Tomasz has inherited a dispatch-desk application that shows Zoom calls in its own window. The code for starting a call is complete, but nothing tidies up after a call finishes, and he needs to know what to take down and in which sequence.

The application uses Custom UI mode in the Zoom Meeting SDK for Windows, where the SDK renders video into a window the app provides. For the end of a meeting, the partner-built Zoom plugin in anthropics/knowledge-work-plugins lists four steps:

```cpp
pContainer->DestroyAllVideoElement();      // remove all render slots
pMgr->DestroyVideoContainer(pContainer);   // destroy the rendering surface
pMgr->DestroyShareRender(pShareRender);    // only if a share render was created
DestroyCustomizedUIMgr(pMgr);              // global cleanup
```

The render slots go first, then the video container that held them. The share render, a separate child window for screen shares, is destroyed only if the app made one. The manager, `pMgr`, goes last, since the two middle steps are called on it.